**Edited a field on the Settings tab, then tried to delete a tester from my Linked billing app. No luck. Bug?**

That is expected behavior in the Claude Console. While the **Settings** tab has unsaved changes, the Console doesn't let you remove a saved test user. Click **Save changes** to keep your edit or **Discard** to drop it. Then remove the address from the **Test users** list and click **Remove** when the Console asks. You don't need to click **Save changes** afterward.

Since **Remove** is the last step, be sure before clicking it: in Linked billing, which is in beta on the Claude API, removing a test user ends every connection to your app that they approved.